**Q: Can I fire Claude Code's startup hooks without having a conversation? I just want the hooks to run and the process to quit.**

That is the job of `--init-only`:

```bash
claude --init-only
```

Claude Code runs your Setup hooks and your `SessionStart` hooks, then exits without starting a conversation. Don't confuse it with the similarly named `--init`. That flag works in print mode only, runs Setup hooks with the `init` matcher, and does so ahead of a session, as in `claude -p --init "query"`. Choose `--init-only` when running the hooks is the whole task and you have no prompt to send.